**`list_tabs` in the Claude Messages API browser toolset**

`list_tabs` is a browser tool in the Claude Messages API that lists all open tabs. For every tab it gives three pieces of information: the tab_id, the title and the URL. Its input type is `BrowserListTabsInput`. The tab_id identifies a tab, and browser tools such as `left_click_drag` and `left_mouse_down` accept an optional `tab_id` field naming the tab to act on.